**Q: A new dispute landed this morning and I haven't set it up yet. Can I just log today's event with `/matter-update` in the claude-for-legal litigation plugin and do intake later?**

Not in that order. The `matter-update` skill in the litigation-legal plugin of anthropics/claude-for-legal has a conflicts gate that it calls unbypassable. Before logging anything, Claude is told to look for the matter's slug (its identifier) in `_log.yaml`, the matter log. If the slug is missing, the instruction is to refuse and send you to `/litigation-legal:matter-intake`. The skill's reasoning is that intake runs the conflicts check and creates the matter workspace, and that no `history.md` exists to append to until the matter has been through intake. Run intake first, then log the event.